**Our analysts started working in a claude.ai project on Monday and I labeled it with `cost_code` on Thursday. Does Monday's usage move under the code?**

It doesn't. A project tag in Claude Enterprise (a label such as `cost_code` set to `CC-4410`) counts in usage and cost reports only from the time it's set. The Monday-to-Thursday usage occurred while the project had no value, so the new tag doesn't cover it. For future projects, apply the tag before anyone starts work. Thursday's change may not be visible right away either, because a tag change can take some hours to reach reports. The Admin API for project tags is in beta for eligible Claude Enterprise organizations.